**Can I rebuild a Claude Tag Bundle's plugin set purely by replaying Activity Feed events?**

Not reliably. On `ccr_agent_proxy_profile_updated`, the fields `plugin_ids_added` and `plugin_ids_removed` hold at most 100 plugins each. `plugin_ids_incomplete` is `true` when plugins might be missing, for example when:

- a list was cut at 100;
- an entry removed from the Bundle wasn't a valid plugin ID;
- your organization uses a customer-managed encryption key or couldn't be checked for one, in which case both lists can be empty.

Handle a missing value separately: an event without `plugin_ids_incomplete` doesn't name the changed plugins. A plugin request that returns `503` might also record no event, so check the Bundle's plugin list. The Claude Tag API is a beta for Claude Enterprise organizations only.